Zero data retention (ZDR) does not cover async tools in Claude Managed Agents, the beta feature that keeps an agent working while its tool calls run. The single exception is self-hosted Managed Agents under Legacy ZDR. Sessions are stateful resources, and their transcripts persist until you delete them.